Input usage on a board-game rules arbiter appeared to fall to almost nothing overnight. Its home-made meter records only `input_tokens`, and the developer had just started reusing a 200k-token rules compendium between questions.

The meter is undercounting. With prompt caching on the Claude Messages API, `input_tokens` covers just the uncached tokens that come after the last cache breakpoint (the last `cache_control` marker). The full input is the sum of three usage fields:

```text
total_input_tokens = cache_read_input_tokens + cache_creation_input_tokens + input_tokens
```

For the cached compendium plus a 50-token question, `cache_read_input_tokens` is 200,000, `cache_creation_input_tokens` (new tokens written to the cache) is 0 and `input_tokens` is 50, for a total of 200,050. The developer should log all three fields, since the breakdown is critical for understanding both costs and rate limit usage.